**A local thread goes quiet after sleep or a quit**

Sleep, or quitting the desktop app or `claude remote-control`, typically leaves a local Claude Code session unresponsive. Remote Control connects claude.ai to such a session, and Claude Code Projects (public beta; Pro, Max, Ultra, Team, Enterprise) use it to run threads on your machine. Recovery starts with waking the computer. If the terminal command has stopped, rerun it from the same folder:

```
claude remote-control
```

If the app has closed, reopen it and check that its Remote Control dropdown is on **Only start new sessions** or **Continue and start new sessions**. The thread's message for this situation is "Lost contact with your folder".